**Transfer notes: what a structured outputs user already knows about strict tool use**

Developers who use structured outputs on Claude Platform to get validated JSON responses can reuse part of that knowledge when they set `strict: true` on a tool. Strict tool use applies a JSON Schema to Claude's tool inputs, and the schema lives in the tool's `input_schema`.

**Carries over directly: zero data retention.** One grammar pipeline runs both features, so the zero data retention terms written for structured outputs cover strict tools too. Eligibility is qualified. Covered Models are subject to restrictions. Prompts and Claude's outputs are not stored, and caching is limited to the JSON schema, for up to 24 hours since last use.

**Needs checking for every tool: HIPAA.** Strict tool use is HIPAA eligible, so it can serve HIPAA workloads, as long as protected health information (PHI) stays out of tool schema definitions. An agent with several strict tools has several schemas to keep clean. The rule reaches beyond the obvious literals in `enum` and `const`: a property name counts, and so does a `pattern` regular expression.

**Worth confirming once: the platform.** Strict tool use is stable on the Claude API and on these cloud offerings:

1. Microsoft Foundry.
2. Claude Models on Google Cloud, in both the Anthropic managed and the Google managed form.
3. Three AWS routes: Claude Platform on AWS, Amazon Bedrock, and Amazon Bedrock (bedrock-runtime).